An engineer at a fund that holds both traditional securities and crypto assets is asked to automate the morning chore of collecting files from outside parties and lining them up. She wonders which part the AI should do and which part ordinary software should do.

The reconciliation use case in Anthropic's guide "The AI Investment Firm" splits the job in two. A scheduled agent pulls files from prime brokers, administrators, exchanges and custodians, or it pulls on-chain balances. Code then matches the positions, trades and cash.

In this design the matching itself belongs to code, and the agent does the gathering on a schedule. The agent returns to the process afterward for each break, meaning an item that did not match: it checks how similar breaks were resolved before, opens a case and drafts the follow-up.